**What terms are stated for this demo?**

Before building on sample code, an engineering manager named Farah likes to note what terms its authors have written down. One of her developers has been experimenting with an agent harness that builds whole applications over several sessions, and she asks what its documentation says about use.

The code is the Autonomous Coding Agent Demo, a minimal harness for long-running autonomous coding with the Claude Agent SDK. It lives in the `autonomous-coding` folder of Anthropic's anthropics/claude-quickstarts repository on GitHub. The answer is at the end of the demo's own README, `autonomous-coding/README.md`, under the heading "License", which follows the troubleshooting entries. The README gives the license in three words: "Internal Anthropic use." Farah copies that wording exactly into her notes, with the file path beside it.